**Getting a Claude Design prototype to its audience**

A prototype made in Claude Design lives under Artifacts as a canvas of artboards, one per screen. It can reach other people as a shared link, an exported file, a deck or a build in Claude Code, and each form suits a different need.

The shared link suits review. Through Share, the designer picks who can open the design and whether they may view, comment or edit. Invited people must have a Claude account. On Team and Enterprise plans, sharing beyond the organization also depends on an organization owner's decision.

When a recipient can't open the link, an exported file takes its place. Export works at three scopes. A single artboard can be saved as a PNG, a PDF or an HTML (.zip) file. The whole prototype can be saved as one web page in HTML, from Share > Export. All artboards can also be collected in one PDF.

A presentation calls for a different artifact. Decks are made with Claude Slides, which explains why artboards have no Present button. A person who asks for slides or a deck can have Claude turn the design into one without leaving the conversation.

Engineers have a direct route to the design. Claude Code can open a Claude Design prototype, so implementation starts from the real artboards and the components they contain, where a screenshot would offer only a picture of them.